**Monitoring refused tool calls on current versions**

A team that wants to watch refused tool calls in Claude Code's OpenTelemetry data should query the tool decision event, `claude_code.tool_decision`, and filter for a `decision` of `"reject"`. A dashboard built on the earlier safety event receives nothing from sessions running v2.1.312 or later. Those versions don't send it, and there's no setting that brings it back. The discontinued event's name is `claude_code.safety_event`.